Long jobs that lean on server-side tools do not always fit into one Claude API response. The API handles tools like web search and code execution in its own sampling loop, and it stops that loop once an iteration limit is reached, even though Claude has more to do. Client code should treat such a response as incomplete and resumable with a follow-up request. It can recognize the case by checking for `stop_reason: "pause_turn"`.